**"Claude finds no tools in the view": causes to check**

"Claude finds no tools in the view" describes an MCP App whose view (its rendered UI) displays and throws no exception, yet Claude doesn't use an app tool registered there. Four causes are possible:

- The change was requested in the same message that opened the app.
- The `inputSchema` passed to `app.registerTool` isn't a schema object.
- The view exceeds an app tool limit, such as 64 tools per view, or Claude can't reach the view.
- The organization or conversation doesn't have app tools.